**Q: I pushed `computerUseEnabled` = true to our machines to enable computer use in Claude Desktop. Nothing changed. Why?**

The key only works as an off switch, and true doesn't turn computer use on. Setting `computerUseEnabled` to false turns off computer use on that computer for every account. It is a Boolean system policy for Team and Enterprise administrators, it isn't set by default, and it requires Claude Desktop version 5.1231.0 or later.

On Windows, the off setting is a DWORD value of 0 under `HKEY_LOCAL_MACHINE\SOFTWARE\Policies\Claude`:

```powershell
Set-ItemProperty -Path "HKLM:\SOFTWARE\Policies\Claude" -Name "computerUseEnabled" -Value 0 -Type DWord
```

Check your per-user policies before deploying it. While that machine-wide key holds any value, Claude Desktop doesn't read `HKEY_CURRENT_USER\SOFTWARE\Policies\Claude`.